**Deciding when to stop using a stored container ID**

An application that saves container IDs from the Claude API code execution tool should count 30 days from each container's creation, because that is when expiration occurs. A pause of roughly 5 minutes only causes a checkpoint, and the next request with the ID brings the container back as long as the 30 days haven't passed. One field is misleading for this calculation, since it rolls forward on a shorter horizon and never shows the 30-day cutoff: `expires_at`, in the `container` object.